**Serving a skill that no catalog shows**

Priya maintains a Model Context Protocol (MCP) server that produces a tailored onboarding guide for each of thousands of warehouse sites. Building a browsable catalog of every guide seems pointless, and she worries that an unlisted guide would be unreachable.

The MCP Skills Extension, proposed in SEP-2640 (created 2026-04-23), fits her case. It serves Agent Skills, which are directories with at least a `SKILL.md` of workflow instructions, by exposing each file as an MCP resource. A server is not required to make its skills enumerable. Any skill's URI, such as `skill://site-onboarding/SKILL.md`, is directly readable through `resources/read` whether or not a listing mentions it. Her server must still implement `skills/list` if it declares the extension, but the result may be empty.

SEP-2640 is Final and kept as a historical record, so later protocol changes are not reflected in it. The current MCP specification holds the authoritative requirements.